**Q: My sentry-autofix server is running locally, but how do I get Sentry to actually notify it when something breaks?**

Sentry reaches the sentry-autofix quickstart (a Claude Managed Agents project in anthropics/claude-quickstarts) through a webhook from an internal integration. In Sentry, go to Settings > Developer Settings and create the internal integration. Subscribe it to the `issue` resource, and set its webhook URL to a tunnel that points at port 3000, where `npm run dev` listens on `http://localhost:3000/webhooks/sentry`. Sentry signs each delivery with the integration's Client Secret, so copy that value to `SENTRY_CLIENT_SECRET` in `.env`. The quickstart's `CLAUDE.md` contains the full walkthrough.